Management of the add-in from the Enterprise Admin Console changes where Claude for Outlook's Microsoft Graph tokens are kept. While a member is signed in with an organization managed this way, Microsoft's sign-in library holds new tokens for Graph calls only in memory. Two limits apply. The library still saves tokens from an Amazon Bedrock sign-in in local storage, including a Microsoft Graph access token with the `User.Read` permission, and it does not remove tokens that it saved in local storage earlier.